**How should I catch a stale-version failure when updating a managed agent?**

*My code searches the error message for certain words to spot a version clash. A reviewer flagged it. Why?*

The reviewer is right: the text of `message` can change, so matching on it is unreliable. Claude Managed Agents (beta) endpoints signal this situation with HTTP status 409 and the error type `conflict_error`. They return it when a request conflicts with the current state of the resource, and updating an agent with a stale `version` is one such case.

Replace the string search with a check that the HTTP status equals 409. Conflict detection should rest on that status code and never on the wording of `message`.